**Q: Reviewing a colleague's Helm `values.yaml` for our Claude Enterprise MCP tunnel. It has `connectTokenSecret: tunnel-connect`, which looks too short to be a token. Did they leave a placeholder in?**

A: No, that value is correct. The file holds no token at all. It names the Kubernetes Secrets where the tokens are stored, and it identifies the tunnel:

```yaml
tunnel:
  id: tnl_01...
  domain: abc123.tunnel.anthropic.com
  connectTokenSecret: tunnel-connect
certificates:
  setupTokenSecret: tunnel-setup
```

`tunnel.connectTokenSecret` names the Secret for the connect token, which the tunnel client connects with. `certificates.setupTokenSecret` names the Secret for the setup token, which lets the setup component add a certificate authority (CA) to the tunnel through the tunnel certificate API (in beta). The lines that need your real values are `tunnel.id` and `tunnel.domain`, which an Owner copies from the tunnel's page in claude.ai.